**Q: House style for solos in litigation-legal: same board and reserve memo questions as in-house?**

No. For solo users, the `/cold-start-interview` skill in Anthropic's claude-for-legal litigation-legal plugin tells Claude to skip the board-memo, reserve-memo and outside-counsel-directive questions entirely. Solo house style covers four things instead: client updates (format, tone and cadence), the retainer or engagement agreement template, privilege conventions (marking and the review mechanic), and legal hold. Legal hold stays on the list because, as the skill puts it, "even for a solo, preservation matters when litigation is anticipated." Claude asks for a hold template if you have one.